Pinning an old exporter isn't the only fix when a TypeScript import fails with "Named export 'SeverityNumber' not found" during Anthropic SDK tracing setup. A project can instead drop `@opentelemetry/sdk-trace-node` and install `@opentelemetry/api`, `@opentelemetry/sdk-trace`, `@opentelemetry/context-async-hooks`, and `@opentelemetry/core`:

```bash
npm install @opentelemetry/api @opentelemetry/sdk-trace @opentelemetry/context-async-hooks @opentelemetry/core
```

The tracer provider then has to be set up the way Anthropic SDK tracing requires, registered ahead of the first traced call. That swap lets the project run the latest `@opentelemetry/exporter-trace-otlp-http`.